**Q: I've been counting `plugin_installed` events to work out which plugins our developers have active in Claude Code. Is that the right approach?**

Not for an inventory. `claude_code.plugin_installed` records the act of installing a plugin, so it tells you that an install happened, not what is running in today's sessions. Use `claude_code.plugin_loaded` instead. Claude Code logs that OpenTelemetry event once for each enabled plugin when a session starts, which makes it the one meant for listing the plugins active across your fleet. The two events complement each other: query `claude_code.plugin_loaded` to see what is enabled at session start, and `claude_code.plugin_installed` to see when installs took place.